Service accounts belong to Claude Console organizations, the kind for building with the Claude API, and each is an identity for a program instead of a person. Code comes to act as a service account in either of two ways: it uses a service account key, or it uses Workload Identity Federation.